Sending the summary request and swapping the history can both be delegated to the Claude SDK tool runner, provided it was created with the `compact-2026-09-04` beta, which it never adds for you. Your code only signals the moment. The runner lets the turn in progress finish, tool calls included, then requests on-demand compaction and adopts the returned message as its history. The signal is spelled `compactBeforeNextTurn()` in TypeScript, Java and PHP, `CompactBeforeNextTurn()` in C# and Go, `compact_before_next_turn` in Ruby, and in Python:

```python
runner.compact_before_next_turn()
```